Nadia maintains a script that talks to her company's HubSpot CRM. She has collected request examples from several places, some with `v3` or `v4` in the path and some with date-based paths, and wants to know whether she can combine them.

The HubSpot CRM API endpoint reference in Anthropic's claude-tag-plugins GitHub repository says not to. That file, `references/api.md`, belongs to the hubspot-api skill inside the hubspot plugin, one of the plugins that connect @claude to SaaS services. It warns: "Don't mix `v3`/`v4` and date-based path forms in one workflow." Nadia should pick one form and keep it throughout.

The reference lists endpoints and does not cover request setup. The bearer header, the `hsapi()` helper and the timeline from v3/v4 to date-based versions are in the skill's `SKILL.md`, under Request setup.